Starting a session in Claude Managed Agents (beta) brings an agent to life. The session references two existing things: an agent, which holds the model, system prompt, tools, MCP servers and skills, and an environment configuration, which says where it runs. Once launched, the session is a running instance of that agent inside that environment, working on a specific task and generating outputs.